**I only care about what our RBAC Groups have set for a Plugin. Right now I fetch everything and discard the company-wide entry in my own code. Is there a neater way?**

Use the optional `target_type` query parameter of the List Plugin Installation Settings endpoint, part of the Plugins API for Claude Enterprise organizations. A target is whoever holds the setting, and this parameter restricts the results to one kind. Pass `rbac_group` to get RBAC Groups' settings, or `organization` to get the organization-wide setting. With curl, the group-only request looks like this:

```bash
curl "https://api.anthropic.com/v1/organizations/plugins/$PLUGIN_ID/installation_settings?target_type=rbac_group" \
    -H 'anthropic-version: 2026-10-21' \
    -H "Authorization: Bearer $ANTHROPIC_API_KEY"
```